# Questions about `$.state` in Claude Code mods

A mod is a Claude Code plugin with JavaScript code that can draw in the interface, and `$.state` is where it holds values for the length of a session.

**What does setup involve?**
There are three steps. List the values in a type declaration file, give that file's path in the plugin manifest's `types` field, and then define, read, and write each value in the module.

**Can I skip the declaration for a small value?**
No. Each value that the code uses has to be declared. For a plugin named `hello-tabs` with an unlisted `count`, `claude plugin validate` fails with `hello-tabs.count is not declared`.

**Where may the mod write state?**
It can write from a callback such as `onPress` or `onSubmit`, or from a hook for another event, such as `session.start`. The `ui.render` hook, which returns what to draw, is limited to reading.

**Which hook should refill state after the user resets the session?**
Use `classic.SessionStart`, filtered on `source`:

```javascript
import { atom, update } from 'claude-code'

const count = atom({ plugin: 'hello-tabs', key: 'count' }, 0)

on('classic.SessionStart', { source: ['clear', 'resume', 'fork'] }, async ($, e, next) => {
  const saved = Number((await $.store.get('count')) ?? 0)
  await update($, count, () => saved)
  return next(e)
})
```

Writing is allowed here because this isn't a `ui.render` hook.

**Why filter at all?**
The event also fires at startup and after compaction, and compaction doesn't reset `$.state`. Only `/clear`, `/resume`, and `/branch` call for this reload.

**Why does the list say `fork` when the command is `/branch`?**
`fork` is the source that `/branch` reports.